Lena, who writes software for a restoration workshop, tried one prompt that said "turn this photo of a metal part into a 3D model." She had no stage at which to check the result against the photo.

The "Image to CAD" workflow with Claude splits the job into a predetermined series of four steps, with a STEP file (an industry standard for 3D models) as the app's product:

1. Feed the image into Claude and ask it to describe the object in detail.
2. Based on that description, ask Claude to model the object with the CadQuery library.
3. Create a rendering of the 3D model.
4. Ask Claude to grade the rendering against the original image. If there are issues, fix them and repeat.

Step 4 gives Lena the missing check, and she writes the sequence and its loop in her own code.